**Hi all, my Java project runs through ProGuard, and I'd rather configure things with system properties than environment variables. Does Anthropic's SDK cope with either of those?**

Both were addressed in Anthropic Java SDK 2.3.0, released on 2025-08-05. That version ensured compatibility with ProGuard and allowed configuring env via system properties.

It included several other client improvements. It added a retryable exception and HTTPS config options. It added `put(String, JsonValue)` methods to both `QueryParams` and `Headers`, written together as `{QueryParams,Headers}#put(String, JsonValue)`. It also allowed setting additional multipart body props. Use 2.3.0 or a later version of anthropic-sdk-java for any of these.